A theater box-office assistant feeds flagged conversations into a dashboard. Its developer modeled the sender kind as a closed enumeration that raises an error on anything unlisted, reasoning that strictness catches bugs early.

For this data, strictness would break on a legitimate change. The dashboard reads from the Safety Cases API, a beta part of the Compliance API that returns the flagged messages listed in a Safety Case, Anthropic's record for a team to investigate. Anthropic can add new types for three fields of a message read: `actor` (the recorded sender), `read_reason` (for example `safeguards_review`), and `content_unavailable_reason`, which sits inside `details`.

Tools that process these reads should accept values they don't recognize. The developer adds a fallback branch that stores the unfamiliar type as received and shows it on the dashboard. That keeps the message saved, which matters because its content expires at most 28 days after its `created_at`.